# Code review: low-level HTTP code moving to v1 of the Anthropic Python SDK

The submitted code was written for a `0.x` release of the `anthropic` package:

```python
import httpx

client.post("/v1/example", body=b"raw payload", cast_to=httpx.Response)
client.messages.create(..., extra_headers={"X-Signature": signature_bytes})

# response comes from a sync .with_raw_response call
text = response.text
data = response.content
```

**The import.** `httpx.Response` is handed to the SDK here. Version 1 is built on `httpx2`, so objects passed to or received from the SDK belong to that package. Either write `import httpx2 as httpx` or rename the references, and update annotations from `httpx.X` to `httpx2.X`.

**The `post` call.** In v1, `body=` is always JSON-serialised on `client.get/post/put/patch/delete`. A raw payload goes in `content=`, which also accepts iterators for streaming uploads.

**The signature header.** Passing `bytes` as a header value worked before, despite the type annotations. It now raises an error, so decode the value to `str`. Also check whether `default_headers` holds the same name in another casing. The later entry now replaces the earlier one, and sending both values requires one comma-joined string.

**The raw response.** On the sync client, `.text` becomes the method call `response.text()` and `.content` becomes `response.read()`. An async version of this code would await them, as `await response.text()` and `await response.read()`, and would also use `await response.parse()` where it had `.parse()`.

The revised code:

```python
import httpx2

client.post("/v1/example", content=b"raw payload", cast_to=httpx2.Response)
client.messages.create(..., extra_headers={"X-Signature": signature_bytes.decode()})

# response comes from a sync .with_raw_response call
text = response.text()
data = response.read()
```